Anthropic has two ways to scope its approval of customer-owned storage in the Enterprise Frontier Safeguards beta: across the entire organization, or for selected workspaces only. When attaching a bucket to a workspace through the Admin API runs into a problem with that approval, the request leaves everything as it was. Read `error.details.error_code` to see which of two approval errors came back. A 400 response carries `grant_required`, and a 503 response carries `authorization_check_unavailable`.